Wide reach from a single tool is attractive early in building a Claude API agent, because almost any action can be expressed as a shell command. That reach has a price for the harness, the code that processes Claude's tool calls: every action shows up in an identical shape, with no action-specific hook for interception, gating, rendering or auditing. The tool with this strength and this cost is bash, and dedicated tools supply the hooks it lacks.